Educators who already work with the AI Fluency Framework and want to start teaching it to their own students are the intended audience of a Claude Academy course on teaching AI Fluency. By the end of its opening 30-minute lesson, they should be able to select and adapt a teaching approach for their students and design learning experiences around it. That first lesson is titled "Welcome & approaches to teaching AI Fluency".